**My script builds the workspace list for a new Claude API telemetry destination. If one ID is bad, does the API skip it and create the destination with the rest?**

It doesn't. If the Claude API refuses one of the IDs in `workspace_ids` on `POST /v1/organizations/telemetry_destinations`, it doesn't create the OpenTelemetry destination at all, so your script should handle that as a failed request.

A few other rules matter for a generated list. The entries are workspace IDs in the `wrkspc_...` form, and one request can carry at most 100 of them. Duplicates are harmless, because an ID sent more than once is added once. On create, the IDs you send become the destination's list, and if you leave `workspace_ids` out, the list starts empty.